Client-side fallback, the beta Claude SDK middleware that retries a refused Messages API request on the next model in your list, carries the fast mode setting over to the retry. If the original request had `speed: "fast"`, the retried request has it too. A fallback model that lacks fast mode can then cause the retry to fail, so check fast mode support for each model you list when your requests use that setting.